**Where Claude Code's allowed tools and ignore patterns moved**

Anyone looking in `.claude.json` for `allowedTools` or `ignorePatterns` should know that Claude Code 1.0.7 (June 2, 2025) moved both to another file. Editing that file also replaced the `claude config` commands, which were deprecated in the same version. The file is `settings.json`. Users accustomed to typing `/allowed-tools` met a rename in 1.0.7 as well, since the command became `/permissions`.